**`array_find()` and `json_decode()` for structured outputs in the Claude PHP SDK**

`array_find()` locates the text block in `$message->content`, where `$message` is the result of a `$client->messages->create()` call that sent a raw JSON schema for structured outputs. The callback matches blocks that are instances of `\Anthropic\Messages\TextBlock`, and the `?? throw` clause raises an exception when none exists. `json_decode()` with `associative: true` then turns the block's `text`, the JSON that follows the schema, into a PHP associative array.

```php
$textBlock = array_find($message->content, static fn ($block): bool => $block instanceof \Anthropic\Messages\TextBlock)
    ?? throw new \RuntimeException('Expected a text block in the response.');
$contact = json_decode($textBlock->text, associative: true);
```